**Uploading new Plugin files from a shell**

An administrator of a Claude Enterprise organization who has updated a Plugin's files can publish them from the command line. The command needs `$PLUGIN_ID` (prefixed `plugin_`), an Admin API key scoped `write:plugins` in `$ANTHROPIC_API_KEY`, and files that include the manifest `.claude-plugin/plugin.json`.

```bash
curl https://api.anthropic.com/v1/organizations/plugins/$PLUGIN_ID/versions \
    -H 'Content-Type: multipart/form-data' \
    -H 'anthropic-version: 2026-10-21' \
    -H "Authorization: Bearer $ANTHROPIC_API_KEY" \
    -F 'files[]=@/path/to/file'
```

This request goes to the Create Plugin Version endpoint of the Claude API's Plugins API. It works for Plugins in a `manual` marketplace, since a repository-synchronized Plugin gets its versions from the repository. Claude Console organizations and those with HIPAA readiness enabled have no access.